**`replayed: true` and the restart of an incomplete block**

`replayed: true` appears in the stream of a resuming request in Resumable Messages (Claude API, beta header `resumption-2026-10-08`). A resuming request is one that sends a resumption token back to continue a paused turn. Its stream delivers the incomplete block again from the start, and the marker identifies that repeated output. Use it in the display alone, to skip what the user has already seen. When building the block, include every delta, marked or not.